Possible security concerns in a skill or plugin can be caught at upload time by running a scan on it. In a Claude Enterprise organization, members set to "Custom" get the ability to run that scan from their custom roles, provided the feature is on for the organization. The capability that grants it is named Skill and plugin security scanning.